A vendor sent Aisha nothing but the address of its MCP endpoint, and she has no idea where the vendor keeps the file that describes the server. With MCP Inspector 2.21.0 or later she doesn't need to know. In the web client she chooses **Add Servers → Import from Server Card…**, where a Server Card is a static JSON description of a remote MCP server. The dialog has a single input, labeled **Card URL, MCP server URL, or domain**.

She pastes the endpoint address and presses **Fetch**. The Inspector first fetches the URL as a card. If what comes back isn't one, it tries the reserved location `<url>/server-card`, once. The validation results then say which URL answered. This fallback belongs to **Fetch** only: the button's **Check** action tests a URL exactly as typed.